Kwame maintains a Python pipeline that summarizes support tickets into database rows. He wrote a simple rule: if the agent's result contains data, save it. During review he spots a result that holds data while also being flagged as an error, and he wonders whether to keep it.

He should discard it. With structured outputs in the Claude Agent SDK, schema-shaped data arrives in `structured_output` on the `ResultMessage`. That message also has an `is_error` flag, which can be true when, for example, the final model request ended in an API error or a refusal. On such a result the `structured_output` value must not be used, even when `subtype` is `success`. His save condition becomes:

```python
if (
    message.subtype == "success"
    and not message.is_error
    and message.structured_output
):
    print(message.structured_output)
```

His database write goes where the `print` is.